A logistics company runs its route-planning agent on its own servers, and the engineer on call wants a dashboard showing waiting jobs, plus a button that ends a runaway job. She assumes she must also write the code that picks up jobs and reports that they are still alive.

With self-hosted sandboxes in Claude Managed Agents (beta, header `managed-agents-2026-04-01`), those duties belong to two different places. The queue statistics call and the stop call run from monitoring or operations tooling, authenticated with the organization API key, so her dashboard uses those two. Claiming work items and keeping them alive is the job of the worker, the process that handles sessions on her hosts. The worker helpers run that claim and keep-alive loop, which means she doesn't call those endpoints directly.